Four chores come with running a message thread (beta) on the Claude Messages API: adding the beta header to each request, creating the thread on turn one, keeping `system` and `tools` off later requests, and holding the whole conversation. One SDK object does all four, which is why it is preferred to hand-written `thread` fields. It is the thread helper, `client.beta.messages.thread` in Python and TypeScript. Its copy of the conversation is in memory only, so anything that must survive process exit needs separate storage by the application.